**Q: My storage connector is declared in `.mcp.json`, so the law-student setup should mark it as connected. Why would it need anything more?**

A declaration isn't enough. The cold-start-interview skill of the law-student plugin, part of Anthropic's claude-for-legal repository, separates two states: a connector listed in `.mcp.json` is *available*, and a connector that is actually responding is *connected*. The skill warns that "confusing them destroys trust." It therefore tells Claude to test the connection by calling a simple MCP tool, such as a list or search, and to report ✓ only on a successful response, never on configuration alone. If there is no way to probe your connector, it is reported as ⚪, configured but not verified.